**The tunnel client log says `relay authenticated`, but a few lines away there's also `at capacity`. This is our Claude Enterprise MCP tunnel on Docker Compose, just recreated. Good enough?**

Not yet. After you recreate the containers, the tunnel client's log has to pass two checks: it shows `relay authenticated`, and it contains no `at capacity` line. Yours passes the first and fails the second, so there is a tunnel client error to diagnose. Look up the cause in the guidance on tunnel client errors.

To view the log again, run this in the install's deployment directory:

```bash
docker compose logs tunnel-client
```

This check is separate from the proxy check, where the `mcp-proxy` log must show `mcp-proxy listening`.